**`client.organization.rbac_groups` (Anthropic Python SDK)**

`client.organization.rbac_groups` manages an organization's RBAC (role-based access control) groups. `create(**params)` sends POST and `list(**params)` sends GET to /v1/organizations/rbac_groups. `retrieve(rbac_group_id)` uses GET, `update(rbac_group_id, **params)` uses POST and `delete(rbac_group_id)` uses DELETE on /v1/organizations/rbac_groups/{rbac_group_id}. In the Anthropic Python SDK, create, retrieve and update return `RBACGroup`, list returns `SyncPageCursor[RBACGroup]`, and delete returns `DeletedRBACGroup`.

```python
group = client.organization.rbac_groups.create(**params)
groups = client.organization.rbac_groups.list()
deleted = client.organization.rbac_groups.delete(rbac_group_id)
```